Text from a non-streamed Claude API reply arrives inside blocks in the Anthropic C# SDK. Reading it takes a loop over the response's `Content` collection and a check on each block, printing only when the check succeeds:

```csharp
AnthropicClient client = new();
var message = await client.Messages.Create(parameters);

foreach (var block in message.Content)
{
    if (block.TryPickText(out var textBlock))
    {
        Console.WriteLine(textBlock.Text);
    }
}
```

Here `parameters` is a `MessageCreateParams`, the awaited call waits for the whole response, and the per-block check that yields `textBlock` is `TryPickText`.